**Question:** IT told me this morning that our servers are now allowed for Claude Desktop on 3P. I've never done this before, so where do I click to work on the remote machine?

**Answer:** Start by quitting and reopening Claude Desktop on a device that has the new configuration. Then go to Code and open the environment picker. Pick an SSH host there, or add one by entering its address, its port, and an identity file. That starts an SSH remote session, in which the Claude Code engine runs on the host while the interface stays on your device. The host has to be permitted by the `sshHostAllowlist` setting, and Claude Desktop on third-party (3P) needs version 1.40609.0 or later for this feature.